**If two variants each answer the same prompt three times, how many records does hillclimb's `state.json` hold for that, and where do the grades live?**

Six. `state.json` is the file an adapter hands to the renderer that builds `report.html`, and in hillclimb schema v2 it stores each rep (one repeated run) of one variant on one case as its own `RepResult`. The grades sit in `scores`, which maps a metric id to a number. Every other `RepResult` field is marked optional, so `scores` is the one you must always write.

```json
"results": {
  "baseline": [
    { "scores": { "correct": 0 } },
    { "scores": { "correct": 1 } },
    { "scores": { "correct": 0 } }
  ],
  "v1": [
    { "scores": { "correct": 1 } },
    { "scores": { "correct": 1 } },
    { "scores": { "correct": 0 } }
  ]
}
```